If every hook fires twice after a `.claude` setup has been packaged into a Claude Code plugin, the original copies are still in place. Packaging copies the `hooks` object out of `settings.json`, so the same hooks exist in two locations until cleanup. After confirming that the plugin works, the fix is to remove the `hooks` object from `settings.json` and delete the originals in `.claude`. The copy that remains is the plugin's `hooks/hooks.json`.